Code review on a ski-rental app flags a Python function that disconnects a renter's Claude account: it hard-codes the app's credential and prints the whole response when something fails.

The function revokes a sign-in connection, the lasting link made by signing in with Claude (in beta, subject to change, possibly unsuitable for production). The `httpx` pattern below reads the client assertion, which authenticates the app, from a file. On failure it raises only the status code and the `error` string, keeping the response body out of logs. On success it reads `revoked_connection_ids`, the list of connections that ended.

```python
import os
from pathlib import Path

import httpx

response = httpx.post(
    "https://auth.claude.com/v1/oauth/revoke",
    json={
        "token": os.environ["USER_REFRESH_TOKEN"],
        "client_id": "clid_01ABcDeFgHiJkLmNoPqRsTuV",
        "client_assertion_type": "urn:ietf:params:oauth:client-assertion-type:jwt-bearer",
        "client_assertion": Path(os.environ["CLIENT_ASSERTION_FILE"]).read_text().strip(),
    },
    timeout=10,
)
if not response.is_success:
    try:
        error = response.json().get("error")
    except ValueError:
        error = None
    code = error if isinstance(error, str) else ""
    raise RuntimeError(f"Revoke failed: {response.status_code} {code}")

print(response.json()["revoked_connection_ids"])
```